A museum's audio-guide chatbot calls `claude-haiku-5-5` through Amazon Bedrock's Converse operation. The developer wants to tell the model, mid-visit, that a gallery has just closed, without rewriting the opening system prompt.

Mid-conversation system messages cover this: a message with `role` `"system"` is appended to `messages` where the instruction begins to apply, and the cached prefix survives. The obstacle is the operation in use. On Amazon Bedrock's `bedrock-runtime`, the feature is available through InvokeModel only, not Converse, so these calls have to move to InvokeModel.

Platform status is stable throughout: the Claude API, Amazon Bedrock, Amazon Bedrock (`bedrock-runtime`, with the InvokeModel condition), Claude Platform on AWS, Claude Models on Google Cloud in both its Anthropic managed and Google managed forms, and Microsoft Foundry. The model must also support the feature, which `claude-haiku-5-5` does.